Acting on a developer's behalf through an outside server takes two things from an agent's configuration: the server's URL and authentication of the agent. Capabilities can then come from MCP tools as well as from a pre-built agent toolset. In the Claude Console's beta builder for Claude Managed Agents, the URL and authentication are handled in the field named MCP servers, and the toolset and MCP tools are handled in the field named Tools.